A construction-estimating product runs two copies of its agent server, one sending model calls to Microsoft Foundry and the other to Amazon Bedrock. Comparing request bodies, the developer sees a user ID field in the first and none in the second, and suspects a configuration mistake.

Both servers are behaving correctly. A self-hosted Claude Managed Agents server decides whether to send `metadata.user_id`, a request-body field that holds the label `cma-server` unless an identifier is configured, by where the call goes.

- **Sent:** on calls to the Claude API, to Microsoft Foundry, and to a model gateway that accepts the same requests as the Claude API.
- **Never sent:** on calls to Amazon Bedrock, to Claude Models on Google Cloud (Google managed), and to a model gateway that takes another request format.

If she later puts a model gateway in front, its request format determines whether the server sends the field.